Every spring a university admissions office has hundreds of course transcripts to summarize. Its lead agent, built on Claude Managed Agents (beta), keeps passing them to the same helper and never launches a large background job, whatever the system prompt says. The agent's configuration reads:

```json
{"type": "coordinator", "agents": ["agent_abc123"]}
```

The limit comes from that `multiagent` type. The older `coordinator` type delegates only to the agents it lists, and it can't start workflow runs. A workflow run is the server's background execution of a program, written by the agent, that runs many agents in phases and combines what they return.

To get workflow runs, the office moves the agent to the `multiagent_20261001` type with `workflows: {"type": "enabled"}`, sending the whole block in one `agents.update()`. On Amazon Bedrock that move is unavailable, because `multiagent` there takes only the `coordinator` type.